**Is there something ready-made for modernizing legacy code with Claude, or do we assemble the process ourselves?**

There is a ready-made option. Anthropic's code modernization plugin packages the legacy-modernization steps described in Anthropic's guide "The AI investment firm." Those steps include having Claude map a legacy system and pull out its business rules, then upgrading, porting, or rebuilding it while running the old and new versions side by side to confirm the outputs match. For other needs, the guide points to more ready-made plugins in three places: the plugin directory, the financial services marketplace, and the knowledge work marketplace.